`from` is required and `organization_id` is optional on `GET /v1/compliance/transparency_log/consistency`, the Compliance API endpoint that proves the Access Transparency transparency log (beta) extends an earlier checkpoint. `from` is an integer, the tree size of the signed checkpoint you hold. It must be at least 1 and no larger than the tree size of the latest checkpoint, and a value outside those bounds returns `400`. `organization_id` is a string.